**Q: Some of our users have shaky setups the first time they join. Can I test their device and network before sending them into an embedded Zoom meeting?**

You can, with an optional preflight gate. The `zoom-meeting-sdk-web` skill in the partner-built Zoom plugin describes it for unstable first-join environments, using Zoom's Probe SDK before you call `ZoomMtg.init()` or `client.join()` in the Zoom Meeting SDK for Web.

The gate has three steps. Begin by running Probe SDK diagnostics on permissions, device and network. Next, apply a readiness policy with three possible outcomes: `allow`, `warn` or `block`. Continue to the Meeting SDK join only when the outcome is `allow` or a `warn` that has been approved. An unapproved `warn` or a `block` does not proceed to the join.